**Q: I've used Ticket Tailor for years and I'm looking at its Claude plugin. Does it do anything with bundles, or with checking attendees in?**

Both areas have tools in the Ticket Tailor plugin for Claude. For bundles, the plugin's Claude marketplace listing shows three: `bundle_create`, `bundle_update` and `bundle_delete`, which match creating, updating and deleting a bundle. For check-ins it shows two: `check_in_create` and `check_ins_get`. The first is named for creating a check-in and the second for retrieving check-ins. Note the small difference in the names: the create tool uses the singular `check_in`, while the retrieval tool uses the plural `check_ins`.